Every Monday morning, a demand generation manager types nearly the same question into her team's Slack channel: how did signups do last week, campaign by campaign? When she is out sick, nobody asks, and the meeting starts without numbers.

Claude Tag, which a team addresses as @Claude in Slack, can turn that habit into a scheduled post. A single message in the channel describes the report and when it should run, and the weekly campaign metrics digest then recurs without anyone asking again.

The digest depends on a data warehouse connection, such as BigQuery or Snowflake, because that is where Claude runs the queries. She checks first by sending `@Claude what can you access from this channel?`, and if no warehouse is connected, an admin can add the connection. Her scheduling message should also name a timezone, since schedules run in UTC.